An incident responder at a telecom provider juggles separate exports from four AI tools, lining up timestamps in a spreadsheet to work out who did what. Kapalins removes that chore for Claude Enterprise. It uses the Claude Compliance API to bring Claude Enterprise activity into one timeline with every other AI tool the organization uses. Each event is attributed to a user and evaluated with the same policy engine and detection rules, and the resulting incidents are backed by an evidence chain.

Access begins in Organization settings > API, where only the Primary Owner can enable the Compliance API. Clicking "+Create key" under Keys produces the access key: the Primary Owner's can cover every linked organization, and an Owner's is limited to their own. He finishes the connection with the Kapalins setup guide.